**Letting only the organization's mods run**

Elena, who administers developer machines at an e-commerce company, learns that some plugins her engineers install contain mods, which run hooks in Claude Code. She wants only the company's own mods active. The control is `allowManagedModsOnly`, which stops every installed mod that doesn't count as the organization's from running its hooks.

It isn't a top-level settings key. It is an option on a built-in plugin, and Elena sets it under `pluginConfigs` in managed settings.

The option doesn't stop a plugin that contains a mod from installing. To keep such plugins off machines, she uses the marketplace policy keys in managed settings, the `strictKnownMarketplaces` allowlist and the `blockedMarketplaces` blocklist, which decide the sources plugins may come from.